The documented example for `anthropic_workspace_service_account`, a resource in the Anthropic Terraform provider (public beta), fills in its three arguments as follows. `workspace_id` refers to another resource through `anthropic_workspace.example_workspace.id`, `service_account_id` is a sample ID string beginning with `svac_`, and `workspace_role` is "workspace_admin".

```terraform
resource "anthropic_workspace_service_account" "example_workspace_service_account" {
  workspace_id       = anthropic_workspace.example_workspace.id
  service_account_id = "svac_01SDCCSbTxrXDpWc1phhtcfK"
  workspace_role     = "workspace_admin"
}
```